# Reviewer's briefing: Claude Security workflows on Bedrock or Foundry

When a change moves the Claude Security plugin's GitHub Action (`anthropics/claude-plugins-official/plugins/claude-security`) from a Claude API key to a cloud provider, the workflow file should show a predictable set of edits.

**Common to both samples.** The `permissions` block gains `id-token: write`. A cloud sign-in step comes before the action and carries this condition:

```yaml
        if: github.event.pull_request.head.repo.full_name == github.repository || !github.event.pull_request
```

The first half is true when a pull request's branch lives in the same repository. The second half is true for any event that is not a pull request. In every other case the step is skipped.

**Amazon Bedrock.** Sign-in uses `aws-actions/configure-aws-credentials@v4` with `role-to-assume: ${{ vars.AWS_ROLE_TO_ASSUME }}` and, in the sample, `aws-region: us-west-2`. The action receives `use_bedrock: "true"`, and its model inputs are `default_sonnet_model: us.anthropic.claude-sonnet-5` and `default_opus_model: us.anthropic.claude-opus-4-8`.

A Bedrock workflow with no sign-in step can still be valid. A Bedrock API key that has an expiry may stand in for it, provided `AWS_BEARER_TOKEN_BEDROCK` is set in `env:` from a secret and the `aws_region` input is set.

**Microsoft Foundry.** Sign-in uses `azure/login@v2` with `client-id: ${{ vars.AZURE_CLIENT_ID }}`, `tenant-id: ${{ vars.AZURE_TENANT_ID }}` and `allow-no-subscriptions: true`. The action receives `use_foundry: "true"` and a `foundry_resource` input holding the resource's name. Its model names have no region prefix: `default_sonnet_model: claude-sonnet-5` and `default_opus_model: claude-opus-4-8`.